Two months after giving staff access to Claude Enterprise, the IT director at a regional logistics firm can show what happened on the platform, but her chief operating officer asks something else: is this actually working? Keeping a record of activity doesn't answer that. Claude Academy's course on deploying Claude Enterprise organizes a rollout into five decisions, and the fifth, Visibility, covers both jobs. One part is the record of what happened. The other is reading adoption signals, the usage numbers that help show whether the rollout is meeting its objective. To answer the executive, she takes out the rollout objective she wrote at the start, which states what success looks like and any constraints, and compares it with what her analytics (the dashboard, Analytics chat and the Analytics API) report about members' use of Claude.